`REFUSAL` is the message Claude Code's privacy mod gives the model when it blocks a call that would send the user's email address as a client's identity. It tells the model to use a generic client name, and to ask the person if a site needs a real contact. The refusal raises no prompt, whoever is there and whatever the permission mode, and neither a saved allow rule nor auto mode's classifier clears it. To send the address, the person sets it in an environment variable the script reads, or runs the command with `!`, which calls the shell tool with no permission check.